**`limit = 0`: no hold for mixed responses**

`limit = 0` is the starting value of the hold limit in Anthropic's Python loop for Claude async tools. The hold limit is how long a `wait` call may stay unanswered. It is raised only if every call in the Messages API response is `wait`:

```python
limit = 0
if all(call.name == "wait" for call in calls):
    limit = MAX_WAIT_SECONDS
```

A response that pairs `wait` with another tool fails the `all(...)` test, so the limit stays at 0 and each call is answered at once. Holding would delay the other tool's first result.